**Brek - Hotel Wholesale Booking: an overview**

Brek - Hotel Wholesale Booking is a plugin listed in the Claude marketplace on claude.com. A user adds it to Claude in order to search for hotels and compare them. Its one-line summary reads: "Search and compare hotels with public and private wholesale rates."

Brek's marketplace listing describes a sequence of three activities. A traveler searches hotels, compares the public rates with the private wholesale rates, and then books on Brek. A markup is an amount added on top of a base price, and Brek's listing says that booking on Brek comes with transparent markups.

Price is only part of what the plugin covers. According to the listing, Brek also helps travelers inspect the details of a property and compare the room offers for it. Three kinds of terms are named for review: breakfast, refundability (whether a payment can be returned) and cancellation. Two offers for the same hotel can therefore be weighed on their conditions as well as on their rates.

The listing also sets a limit on what happens through Claude. Four things are completed on Brek's own website, brek.com, and the listing says that they are completed securely there:

- exact private prices
- sign-in
- payment
- booking

A traveler who has compared public and private wholesale rates with the plugin still goes to brek.com for the exact private price, and the reservation is paid for and made on that site.